Priya teaches an evening course on technology for adult learners and is preparing a slide on how AI companies talk about privacy. As a shortcut, she copied a generic paragraph she once wrote about ordinary software vendors and swapped in Anthropic's name. It reads as though the kind of technology makes no difference.

Anthropic's own statement on GDPR (the General Data Protection Regulation) and related issues gives her a more accurate line. The company assesses worldwide privacy laws and regulations, along with its customers' needs, in what it calls the unique context of artificial intelligence and large language models. Priya's slide should name that setting explicitly. For students who want detail on how Anthropic handles personal data, she can list its Privacy Policy, Data Processing Addendum, and Help Center articles.